**Folders, skills and memory as standing instructions for Claude**

A folder with files, a skill and Claude's memory are three ways to give Claude standing instructions, and each is more flexible than adding global instructions, the user-written text that sits in every chat. The folder holds files that Claude can reference, which suits context meant for selective access. A skill is a set of standing instructions that the user triggers when helpful. Memory, provided it is turned on, has Claude take notes on important things the user shares and include them in its context.